**My pipeline puts product photos into Anthropic's Files API in step one. In step two, must I encode each photo again to ask Claude about it?**

No, you can refer to the upload instead. An image block in the Claude Messages API has a `source` object, and the `type` inside it can be `file`. That source type exists to reference an image that was uploaded through the Files API, which matches your setup. The block's outer label remains `"type": "image"`, and it goes in the user message's `content` list next to your text question.

The two other source types serve different starting points: `base64` carries the encoded image inside the request, and `url` points to a web address. Supported media types are `image/jpeg`, `image/png`, `image/gif` and `image/webp`.